Mirela has just inherited a colleague's Unreal project that embeds Zoom meetings, and several things seem broken at once. She wants a short list of the usual trouble spots before she starts digging.

Anthropic's `anthropics/knowledge-work-plugins` repository on GitHub contains a partner-built Zoom plugin, a Claude plugin for planning, building and debugging Zoom integrations. Inside it is a troubleshooting guide titled "Unreal Common Issues" for the Zoom Meeting SDK on Unreal, at this path:

```
partner-built/zoom-plugin/skills/meeting-sdk/unreal/troubleshooting/common-issues.md
```

The guide covers four problem areas:

1. Wrapper method mismatch
2. Join/start behavior not matching expectations
3. Version mismatch issues
4. Packaging contradictions

Each heading comes with one or two checks. Mirela can sort her symptoms under these four headings and then run the checks listed for each.